Picking one way to use Claude on Google Cloud does not lock a project in. A team on Claude Models on Google Cloud (Google managed) can follow the steps for moving to Claude Models on Google Cloud (Anthropic managed), and separate steps cover the opposite move. Teams with an existing Anthropic organization that call `api.anthropic.com` using an API key are on neither offering, and they can move those calls to Claude Models on Google Cloud (Anthropic managed).